**references/report-format.md in the ib-check-deck skill**

`references/report-format.md` is a reference file in the ib-check-deck skill, which is part of the Pitch Agent plugin in Anthropic's GitHub repository anthropics/financial-services. Its full path is `plugins/agent-plugins/pitch-agent/skills/ib-check-deck/references/report-format.md`. The file defines two things. The first is a Markdown template for a "Deck Check Report", which records the issues found in a presentation. The second is a severity classification that sorts those issues into three levels: Critical, Important and Minor.